# Design note: matching server tool calls to results in a transcript viewer

Our viewer displays Claude API conversations and shows each server tool call beside its result. Server tools are those that Anthropic runs, such as `web_fetch`; a call is a `server_tool_use` block whose `id` begins with `srvtoolu_`.

**Decision: index by id across the whole conversation.** A result block names its call through `tool_use_id`, and that field defines the pairing. Looking at the next block is unreliable. When Claude directly calls a server tool together with a client tool (one that our code runs), the call arrives in one response and its result in a later one, which does not contain the `server_tool_use` block again. The viewer therefore keeps a map from `srvtoolu_` ids to calls that outlives a single response.

**Pending state.** A call with no matching result is shown as pending. This can follow a mixed response with `stop_reason: "tool_use"` or a `pause_turn` response, in which the API paused its server-side loop. Either way, the API executes the waiting tool as the next request begins.

**Rendering a fetched text page.** The result has this nesting:

```json
{
  "type": "web_fetch_tool_result",
  "tool_use_id": "srvtoolu_01HxbWnMRmbWyMfUtJKC45rA",
  "content": {
    "type": "web_fetch_result",
    "url": "https://example.com/article",
    "content": {
      "type": "document",
      "source": {
        "type": "text",
        "media_type": "text/plain",
        "data": "Full text content of the article..."
      }
    }
  }
}
```

The viewer reads the address from `content.url` and the page text from `content.content.source.data`. There are two `content` levels: the outer one has type `web_fetch_result`, and the inner one has type `document`.